At a coffee roastery, the wholesale assistant's lookup function joins all matching brew guides into one long string and returns it to Claude. The developer would rather keep each guide separate, so that café owners see which one an answer came from.

With Anthropic's Python SDK for the Claude Messages API, the handler can return a list of `SearchResultBlockParam` objects, the typed form of `search_result` content blocks. That list becomes the `content` of a `ToolResultBlockParam`. These types, along with `TextBlockParam` and `MessageParam`, are imported from `anthropic.types`. Here `tool_use` is the tool request block found in Claude's response:

```python
from anthropic.types import (
    MessageParam,
    TextBlockParam,
    SearchResultBlockParam,
    ToolResultBlockParam,
)

def search_knowledge_base(query):
    return [
        SearchResultBlockParam(
            type="search_result",
            source="kb://brew-guide-filter",
            title="Filter Brew Guide",
            content=[TextBlockParam(type="text", text="Rinse the paper filter first.")],
            citations={"enabled": True},
        )
    ]

result_block = ToolResultBlockParam(
    type="tool_result",
    tool_use_id=tool_use.id,
    content=search_knowledge_base(tool_use.input["query"]),
)
```

All results in a request must share the same citations setting.